**Worked Example: From Audit to Test with WooCommerce Sales & CRO - Automations.app**

Consider a shop owner with a WooCommerce store who wants to know where visitors leave and which fixes would pay off. The owner turns to WooCommerce Sales & CRO - Automations.app, a plugin in the Claude marketplace. The steps below follow the order in which the marketplace listing presents the plugin's work.

**Step 1: Audit.** The owner supplies the URL of the Woo store, and the plugin audits it to locate where shoppers drop off.

**Step 2: Plan.** With the drop-off points in hand, the owner moves on to planning. Four kinds of work can be planned with the plugin: cart recovery, email campaigns, signup forms and popups. This owner might choose a signup form and a cart recovery effort.

**Step 3: Read the recommendations with the disclosure in mind.** The listing states that results may suggest a free signup for Poptin's own service, and that they may mention Poptin's paid plans. If such a suggestion shows up in the owner's results, it is behavior the listing disclosed in advance.

**Step 4: Test.** After planning comes testing, which asks which changes bring in more sales and more profit. The listing names both measures, so the owner would look at the signup form and the cart recovery effort in terms of profit as well as sales.